Reliable, native access to GitLab from Claude Code comes, by the account on the Claude plugin marketplace, from going through GitLab's official MCP API. The integration that uses this interface is the marketplace's GitLab plugin, which connects Claude Code to a user's GitLab instance for work on repositories, merge requests and CI/CD pipelines.